**Tracing schema output back to Pydantic declarations**

Strict tool use in the Messages API needs `"additionalProperties": false` on every object of a tool's schema, and a field that may be absent in meaning needs a way to be null. When the schema is generated in Python from a Pydantic class, both come from short declarations. The `additionalProperties` line originates in `"extra": "forbid"`. An `anyOf` holding `{"pattern": "^PE-\\d{5}$", "type": "string"}` and `{"type": "null"}` originates in the type `str | None` combined with a `Field` pattern.

```python
class StampRequest(BaseModel):
    model_config = {"extra": "forbid"}
    # ...
    pe_license_number: str | None = Field(pattern=r"^PE-\d{5}$")
```